Why does Claude Opus 4.8 keep thinking when a direct reply would have been enough? A lengthy or complicated system prompt can be the cause. The behavior is adjustable, because the triggering of adaptive thinking (the mode set by `thinking: {type: "adaptive"}`) responds to instructions. One example to add:

```text
Thinking adds latency and should only be used when it will meaningfully improve answer quality — typically for problems that require multistep reasoning. When in doubt, respond directly.
```

After adding such a line, check its impact on performance by measuring results.